A tool in the Claude API can be reached in two ways: Claude calls it itself, or the call originates inside a code execution container. For the web tools, the version decides which applies when nothing is specified. Web search and web fetch versions that predate `_20260209` start out as direct-only, whereas the `_20260209` versions start out callable from code execution alone. To choose either route, or both, set `allowed_callers` on the tool, using `"direct"` for the first and a value such as `"code_execution_20260120"` for the second.